`/flash/main.py` is the launcher menu of the Cardputer Buddy app bundle, and it replaces the boot flow of UIFlow, the firmware flashed onto the Cardputer-Adv. Beside it in `/flash/` are the `buddy_*.py` files, which are shared libraries for BLE (Bluetooth Low Energy), UI, state, protocol and chars. Another file there, `burst_frames.py`, holds sprite frames. The `cardputer-buddy` skill in Anthropic's cwc-makers plugin documents this device layout.